**Choosing between a capability and a method for Claude**

Sending an email or looking up a code section means reaching data or taking an action. For needs like these, Claude makes a call and something else does the running, which is the job of a tool on the Claude Platform. A different need is telling Claude the way a task should be carried out, and that job belongs to a Skill, which is a packaged procedure. To decide, ask whether the gap is in what Claude can do (a tool) or in how the work should be done (a Skill).